**Worked example: Pluto prepares to claim its domain in Claude Enterprise**

Pluto, an example company deploying Claude Enterprise, worked through the six prerequisites that precede group design. The exercise calls for recording two things per item, its status and who owns it, and clearing every missing hard block and every unowned item before settings decisions start.

Ownership at Pluto looked like this. The identity team connected single sign-on in the first week and also stood up the provisioning app. The IT lead held the admin roles, the two directly assigned Owners and the group naming convention. The CIO kept the Primary Owner role, deliberately out of daily use, and the CFO's delegate was the billing owner.

Domain claiming, which pulls everyone signing in with a company address into the organization, was the one real hurdle. It is the final must-do because accounts that move need a working sign-in path, and that path comes from the earlier work. About forty people, mostly engineers, already used Claude on Pluto's email domain.

The IT lead warned them two weeks before initiating the claim. The notice gave the claim date and the 30-day window, laid out the choice between bringing conversations and projects or starting fresh, and told people to save what they relied on since custom skills and connected apps would not carry over. It added that a fresh account was the default, that the personal account would be deactivated, that a deadline reminder would arrive by email and in the product, and whom to contact with questions. Once claiming was on, all of those members came under Pluto's control.